An online game studio uses Claude Managed Agents to write quest dialogue overnight. Each morning a few quests are marked complete yet have no finished script. The pipeline's check on the `session.status_idle` event, written in Python over the parsed event, looks like this:

```python
refused = (event.get("stop_reason") or {}).get("type") == "refusal"
```

The check reads only one of two fields. A refusal, meaning a safety classifier declined the request, can show in `stop_reason.type` or in `stop_details.type`, and in Claude Managed Agents either field can be the sole sign. A turn flagged only in `stop_details` slips past this line and is counted as finished. Testing only `stop_details.type` would have the mirror-image gap.

The corrected version inspects both:

```python
refused = any(
    (event.get(field) or {}).get("type") == "refusal"
    for field in ("stop_reason", "stop_details")
)
```

With that change, the studio's pipeline can flag those quests for a writer.